**Checklist before changing a live agent's web tool settings**

Use this list when revising the `web_search` or `web_fetch` entry of an existing agent in Claude Managed Agents (beta header `managed-agents-2026-04-01`). Those entries can hold `allowed_domains`, the only hosts a tool can reach, or `blocked_domains`, the hosts it cannot reach.

**Lifting a restriction.** Removing the last domain must not leave `[]` behind. The API rejects an empty list with a 400 `invalid_request_error`, such as `allowed_domains: Empty list of domains is ambiguous. Provide at least one domain or null.` An unrestricted entry omits the field or sends `null`:

```json
{"name": "web_search", "allowed_domains": null}
```

**Adding a site to an allowlist.** Correct spelling is not the only test. The API refuses an `allowed_domains` entry that Anthropic's crawler is not allowed to access.

**Running in a restricted network.** If sessions use a cloud environment with `limited` networking, creating or updating a session also checks `allowed_domains` against that environment's `allowed_hosts` list. Confirm that the new domain is within `allowed_hosts`.

**Copying a list from one tool to the other.** A `web_search` list may contain path suffixes like `example.com/blog`, and `web_fetch` accepts none, so strip the paths first. Any path kept on `web_search` must be free of spaces, `?`, `#` and the characters `$ , | ^ !`. Consider dropping it there as well: the search provider matches such suffixes as URL patterns rather than strict host rules, which is why plain hostnames are preferred.

**Adjusting how much page text the agent receives.** Set `max_content_tokens` on the `web_fetch` entry. It caps the fetched page content included in the context and has to be a positive integer:

```json
{"name": "web_fetch", "max_content_tokens": 30000}
```